Filtering by event type, choosing a sort direction, and capping the number of results are three controls you use when listing the events of a Claude Managed Agents (beta) session. Their base names are `types`, `order`, and `limit`, but some clients spell them differently. This table goes from each control to its spelling:

| Control | curl | CLI | C# and Go |
| --- | --- | --- | --- |
| Event type filter | `types[]` | `--type` | `Types` |
| Sort direction | `order` | `--order` | `Order` |
| Result cap | `limit` | `--max-items` | `Limit` |